# Briefing: the guardrails on editing a Legal Builder Hub profile

The `customize` skill of the Legal Builder Hub plugin, in Anthropic's claude-for-legal repository, edits the profile that governs how the hub finds, checks and updates community legal skills. It closes with four guardrails that bind what Claude should do during an edit.

**No section is ever deleted.** A request to "remove" a watched registry, meaning a GitHub repository or URL the hub pulls skills from, is to be met with an offer to mark it `[Paused]`. The install history survives a pause, while update checks stop.

**Contradictions are raised with the user.** When a change would leave the profile internally inconsistent, Claude is told to flag the tension. The skill names two cases: auto-update switched on while QA strictness is off, and a practice profile that matches none of the installed plugins.

**Weakened safeguards are called out.** `/skills-qa`, the check on a candidate skill before install, exists to run the Legal Skill Design Framework checks. These consist of nine design parameters, three legal failure modes and a trust-surface check. Because switching them off defeats the point of `/skills-qa`, a user who wants lower strictness should be pointed to the middle band, and disabling the check is not the recommendation.

**Edits happen singly.** The skill's wording is "One change at a time. Don't re-ask the whole interview." The interview in question is the cold-start setup. For each change, Claude's job is to show what the value is now, ask for the replacement, explain the downstream consequences, confirm, and write the result to the config.